**Can I see in my own AWS account when Anthropic uses my bucket's IAM roles?**

*We set up customer-owned storage on Amazon S3 for Enterprise Frontier Safeguards. I opened CloudTrail to look for Anthropic's activity and found nothing. Do I need to create a trail first?*

No setup is needed, so check which region you're viewing. With customer-owned storage for Enterprise Frontier Safeguards (in beta) on Amazon S3, AWS CloudTrail logs a call in your account every time Anthropic assumes one of your IAM roles. Those records appear in CloudTrail **Event history** in `us-east-2`. Because **Event history** displays a single AWS region at a time, switch to `us-east-2` before you search. It holds these records for 90 days.